**Q: We named our key `anthropic-cmek` in AWS. Is that alias what Claude wants?**

Claude asks for the key's ARN. For customer-managed encryption keys (CMEK), on both Claude Platform and Claude Enterprise, you paste the ARN into the **KMS key ARN** field and click **Add**. Copy it from the key's page under **Customer managed keys** in the AWS KMS console.

Before pasting, compare the dialog's **Organization ID for the key policy** with your key policy. The policy must contain that value, which goes in this condition:

```json
"StringEquals": {
  "kms:EncryptionContext:anthropic:org_uuid": ["<ORGANIZATION_UUID>"]
}
```

Verification fails without the condition. On Claude Enterprise, clicking **Add** is irreversible, because the organization's key can't be removed or replaced afterward.